**Q: What should my request look like when I want Claude in Chrome to gather product metrics? "Get my numbers" feels too vague.**

It is. Name the metrics that matter and the tool each comes from, and add the output format if you have one in mind. For example:

```text
Pull my weekly metrics from both my Amplitude and Mixpanel open tabs.

From Amplitude:
- Weekly active users (WAU), past 4 weeks
- New user signups, this week vs. last week
- Retention (Day 1, Day 7, Day 30) for the cohort from 30 days ago

From Mixpanel:
- Feature adoption rate for new dashboard (% of WAU who used it)
- Conversion rate through onboarding flow
- Top 5 events by volume this week

Output: Format as a summary I can paste into our weekly product update.
```

With that, Claude in Chrome takes care of navigating the dashboards and extracting the figures, using the sessions you're logged into.